**How a question travels through the multi-document agents**

"What is the population of Toronto?" passes through two choices in the Claude Cookbook's multi-document agents notebook, a Python LlamaIndex recipe dated March 2, 2024. The top-level retriever first hands it to the Toronto `ReActAgent`. That agent then decides between its vector tool, for specific context, and its summary tool, for summarization, and here it calls `vector_tool`. A single call starts both steps: `response = query_engine.query("What is the population of Toronto?")`. The code reads the answer text from `response.response`.